**The `timeout` option of `app.downloadFile`**

`timeout` sets how many milliseconds the MCP Apps SDK waits for the result of `app.downloadFile`, replacing the default of 60 seconds. An MCP App (an MCP server's interactive UI rendered in Claude) passes it in the second argument, separate from the object that holds `contents`. The method requires `@modelcontextprotocol/ext-apps` 1.1.2 or later. This TypeScript call waits 600,000 milliseconds, or 10 minutes:

```ts
const { isError } = await app.downloadFile(
  {
    contents: [
      { type: "resource", resource: { uri: "file:///shopping-list.csv", mimeType: "text/csv", text: "item,quantity\nmilk,2\n" } }
    ]
  },
  { timeout: 600_000 }
);
```